Desktop Commander, an extension for Claude, pairs two kinds of access: the local filesystem and full control of the terminal. According to its Claude marketplace listing, this combination lets it handle technical tasks given in natural language. The listing marks the range of that work with two endpoints, "from organizing repositories to creating complete applications."